A sign of activity with no reasoning attached is what a Claude Managed Agents session gives clients when it reports thinking. Picture a dashboard that logs session events so that an engineer can later review why the agent chose a particular step. The thinking-related entries would record that progress happened, yet none of Claude's thinking text would appear in them. The event behind those entries is `agent.thinking`, which exists to signal progress and is empty of reasoning content.